Mariam builds a support tool for an online furniture shop, where agents view a web page together with a customer to help finish an order. The shared sessions work on her own laptop, but two customers report that theirs failed, and she wants to know what to check first.

The partner-built Zoom plugin for Claude, in Anthropic's knowledge-work-plugins GitHub repository, helps with planning, building and debugging Zoom integrations. Its cobrowse-sdk skill includes a browser compatibility troubleshooting page that names two checks. The first is to validate the supported browser matrix, meaning the set of browsers the integration is meant to support. The second is to test privacy and cookie constraints, since these may affect cobrowse sessions.

Mariam therefore confirms her list of supported browsers against the ones those customers used, then repeats the session under different privacy and cookie settings to see whether they cause the failure.